**Design note: a shared briefing format for a team using Claude Cowork**

*Goal.* A leader, their direct reports and their executive assistant should all produce week-ahead meeting briefings that look alike, and a colleague who covers for the leader should arrive on Monday with the same context.

*Starting material.* The Productivity plugin for Claude Cowork offers skills for meeting prep, inbox sweeps, daily rundowns and decision logs. Its personal-planning skills, including `/start`, arrive already built to step through a calendar and gather context event by event, so the team adapts an existing structure.

*Choice 1: the briefing ranks meetings.* The request includes the words "flag the three I most need to prep for." This wording has Claude make a priority call, where it might otherwise treat all meetings as equally important.

*Choice 2: the briefing is one document.* The request also says "Write it all to a single week-ahead doc." A reader gets one piece to go through from top to bottom on Sunday and avoids clicking through a folder of separate files.

*Choice 3: the standards travel in the skill.* Once the leader has customized `/start`, the skill carries their skip list, their prep tiers and their agenda format. Sharing that customized skill is what gets directs and the assistant producing briefings in one consistent shape, and it gives anyone filling in the same view of the week that the leader would have.